**Pre-launch checklist for requests that skip Claude's thinking**

Turning off thinking makes Claude answer without reasoning first. Before shipping a workload that depends on it, confirm four things.

**1. The product is the Messages API.** That is the only API where thinking can be switched off, through `thinking.type`. Managed Agents always thinks. For an agent, reduce effort on its model instead.

**2. The model is on the supported list.** Ten model IDs qualify: `claude-haiku-5-5`, `claude-haiku-4-5-20251001`, `claude-sonnet-5-5`, `claude-sonnet-5`, `claude-sonnet-4-6`, `claude-opus-5`, `claude-opus-4-8`, `claude-opus-4-7`, `claude-opus-4-6` and `claude-opus-4-5-20251101`. The value depends on the model. Claude Sonnet 5.5 takes `between_tools`, while Claude Haiku 5.5 and Claude Opus 5 take `disabled`, and all three do so only at `high` effort or lower.

**3. The platform offers it.** The feature has stable status, not beta, on each of these:

- Claude API
- Amazon Bedrock, and Amazon Bedrock (bedrock-runtime)
- Claude Platform on AWS
- Claude Models on Google Cloud, in both the Anthropic managed and Google managed forms
- Microsoft Foundry

The value and effort conditions from item 2 are the same on every platform in this list.

**4. The data retention terms are understood.** Turning off thinking is eligible for zero data retention (ZDR). The eligibility has an exception: restrictions apply to Covered Models, so check whether the chosen model is one of them before relying on it.